`client.converse_stream(messages=messages, modelId=model_id)` is the starting call for streaming Claude on Amazon Bedrock in Python. Its result is then iterated through `response["stream"]`, and printing each item shows every event as it arrives, so the reply appears in chunks rather than all at once. In the example, `client` is the Bedrock client, `model_id` holds the Claude model ID and `add_user_message` is a helper that puts a user message into the `messages` list.

```python
messages = []
add_user_message(messages, "Write a 1 sentence description of a fake database")
response = client.converse_stream(messages=messages, modelId=model_id)

for event in response["stream"]:
    print(event)
```